A product manager at a board-game publisher wants a year-in-review built from old Claude brainstorming chats. The developer finds two holes. The oldest chats aged out under the company's claude.ai retention setting, and one project was removed by an admin script that called a `DELETE` endpoint.

Neither can be recovered through the Compliance API on Claude Platform. It does not include content removed by the organization's retention policy, and it does not include content hard-deleted through the Compliance API itself. A hard delete is permanent, with no recovery window.

The remedy applies to future content. Chat and file content that is needed beyond the retention window should be exported before the window expires. Any workflow that might issue a hard delete should retrieve and archive the target content first. The review can use only what is still retrievable or was already exported.